**Which Claude Tag Bundles the API can change**

The Claude Tag API is in beta (header `experimental-claude-tag-2026-10-21`) and is available to Claude Enterprise organizations only. One of its main objects is the Bundle. A Bundle's contents are five things: instructions, repositories, plugins, credentials, and domain entries. The API can't edit these contents for every Bundle, and some can be changed only in claude.ai.

The first thing that decides editability is where the Bundle is attached. Four kinds of attachment leave a Bundle open to API changes: channels, group direct messages, workspaces, and your Slack defaults, which are Claude Tag's **Slack** page in claude.ai. A channel rule, which applies a Bundle to channels by name, is also no obstacle.

Most other attachments are unsupported. A project is one example, and an Enterprise Grid as a whole is another. With such an attachment in place, the API still lets you delete the Bundle's credentials, but it answers every other content change with `400` and `bundle_attachment_not_supported`. These attachments are easy to miss. A Bundle target is the record of one Bundle attached to one Slack channel or workspace, and most unsupported attachments have no such record, so they might be absent from a list of the Bundle's targets.

Two further kinds of Bundle are closed because of their role. The on-call Bundle, which claude.ai attaches as part of an on-call setup, is visible: you can list it and read it. An attempt to change its contents returns `400` with `bundle_on_call`. Bundles that Claude Tag manages for itself aren't visible at all. The API leaves them out of lists and returns `404` for requests about them. A channel's own Bundle belongs to this group: Claude Tag creates it for the channel, and people edit it in claude.ai.